A freelance developer has a bare Ubuntu 22 server and wants to compile a C++ program that takes part in Zoom meetings. He wonders which system packages he cannot skip.

The Meeting SDK Linux reference in the partner-built Zoom plugin (anthropics/knowledge-work-plugins) answers this for Ubuntu 22/23. The build essentials, `build-essential` and `cmake`, come first. Eight X11/XCB libraries follow, and the reference labels them "required by SDK", meaning that the Zoom Meeting SDK depends on them:

```bash
apt-get update
apt-get install -y build-essential cmake

apt-get install -y --no-install-recommends --no-install-suggests \
    libx11-xcb1 \
    libxcb-xfixes0 \
    libxcb-shape0 \
    libxcb-shm0 \
    libxcb-randr0 \
    libxcb-image0 \
    libxcb-keysyms1 \
    libxcb-xtest0
```

He should install all eight with apt-get before building, since none of them belongs to the reference's optional groups.